An agent observability platform, the system that stores run transcripts and lets experts review them, needs approvals of its own, according to Anthropic's article "Don't let infrastructure slow down your agent build" (December 14, 2026). Transcripts contain whatever the agent read, so compliance will want to decide where they are stored, who can open them, and how long they are kept. The review page shows the same records, so it has to be hosted inside the company's network, with single sign-on and a deployment approval.